**Q: What goes in the input schema if I want a Claude tool on Bedrock to accept any JSON at all?**

Two settings are needed. The flexible tool extraction technique in the Claude Academy course "Claude with Amazon Bedrock" uses a generic tool called `to_json`. Its input schema sets `"json"` to type `"object"` and sets `"additionalProperties"` to `True`. Allowing additional properties is what lets the tool accept any JSON.

Since that schema says nothing about your particular fields, you spell out the exact structure in the prompt and tell Claude to pass it to `to_json`. Expect output that is high quality but not quite as good as what a dedicated, detailed schema gives you.